# Worked Example: A Card Widget for One Result or Many

Suppose a developer is building an MCP app, meaning an MCP server that renders interactive widgets in chat. Users sometimes want one result in detail and sometimes several side by side. Each result has an image, and the data source returns images with wildly varying aspect ratios. The design notes in the `build-mcp-app` skill, from Anthropic's `mcp-server-dev` plugin, apply as follows.

**Number of tools.** The developer's first sketch has a detail tool and a comparison tool. The skill recommends forking layout by item count, not by tool count, so the two become one tool that accepts `items[]`. The widget shows a detail view when `items.length === 1` and a carousel when there are more. The skill gives two benefits: a simple server schema, and Claude choosing the count naturally.

**Scope of the widget.** The developer resists growing the cards into a mega-widget that does everything. The skill's pattern is one tool, one focused widget and one clear result shape, which it says Claude reasons about far better.

**Explaining each choice.** Every item gets a short `note` field saying why Claude picked it. The widget renders the note as a callout on the card, so the user reads the reasoning next to the choice. The developer mentions `note` in the tool description so that Claude populates it.

**Images.** Normalization happens on the server. Before fetching an image to inline it as a data URL, the server rewrites it to a predictable variant, for example a square-bounded one. In the widget, the image container gets a fixed `aspect-ratio` and `object-fit: contain`, so that everything sits centered.